**Context in Claude Cowork**

Claude Cowork, a workspace in the Claude desktop app, takes a description of an outcome and produces a deliverable. Austin Lau, Anthropic's growth marketing lead, argued in a June 3, 2026 article that the quality of that deliverable depends mostly on context. In his view, what separates a mediocre output from a great one is almost never the prompt. The deciding factor is whether the user has provided enough rich context for Claude to work with.

Context begins with raw material. A user can drop files into Claude Cowork, direct it to a folder on the computer, or connect a frequently used app, with Slack, Gmail, Notion and a CRM among Lau's examples. The user then describes the final deliverable and supplies any further context that it requires.

Lau's Google Search Console reporting shows what that further context can look like. He directs Claude to set the last seven days against the prior seven, to include only specific countries, to flag whatever moved meaningfully, and to follow his preferred report template. He can then adjust the result or put follow-up questions to Claude.

Some context is missing because the user never thought to state it. The trap, Lau says, is assuming that Claude already knows what is obvious to you. Having Claude ask clarifying questions before the task surfaces these gaps, such as the time period in question, the meaning of "good" in this case, or edge cases known to the user and not to Claude. He estimates that five questions take 30 seconds to answer up front, whereas gaps discovered afterwards cost time and tokens and are a pain to fix.